The `"skills": ["./"]` declaration for Claude Code plugin skills behaved differently from version 2.1.94 (April 7, 2026):

```
"skills": ["./"]
```

A skill declared this way took its invocation name from the `name` in its frontmatter instead of the directory basename, so the name stayed stable across install methods. The `keep-coding-instructions` frontmatter field gained support in plugin output styles in the same version.